General purpose knowledge work agents were predicted to define 2026, after a 2025 characterized as “the year of coding agents.” The forecast, that “2026 will be the year of general purpose knowledge work agents,” came from Andrew Lee, a co-founder of Firebase and the CEO of Tasklet, a startup whose cloud agents are built on Claude.